Two calls feed the cost screen of a meal-kit company's internal admin tool. One fetches Claude spend per project, and the other fetches the same request ungrouped as a grand total. Occasionally the two disagree, even though the code counts the rows with no project.

The Usage and Cost Analytics API (reports by project and project tag are in beta, header `analytics-usage-cost-2026-08-24`) offers a way to tell why. Each response carries a `data_refreshed_at` timestamp beside `data`. With both JSON responses parsed in Python:

```python
refreshed_between = report["data_refreshed_at"] != total["data_refreshed_at"]
```

When the values differ, the data was refreshed between the two requests, so both must be sent again.

The SDK spellings vary. Java and PHP use `dataRefreshedAt`, while C# and Go use `DataRefreshedAt` and call the results field `Data`.